Two different questions arise for any latency change in a Claude API application: does it raise spending, and does it affect the answers? Knowing that spending stays flat settles only the first. The second stays open until the project's quality eval has been run, and before then the change cannot be described as safe, free or unable to shift answers. For that reason the wording "adds no cost" in the claude-api skill's `/claude-api latency-optimize` workflow is limited to dollars.